A tech lead pastes the same list of "bugs we keep hitting" at the top of every automated code review, because each new conversation starts from nothing.

The Claude memory tool (`memory_20250818`) on the Claude API enables cross-conversation learning: Claude writes what it learns to files under `/memories` and can read them later. The Claude Cookbook code review demo (Python, for Claude Sonnet 4.6, dated May 22, 2025, with memory in beta) showed this. Reviewing a threaded web scraper, Claude Sonnet 4.6 stored a race-condition pattern with its symptom, cause, solution and red flags. In a new conversation it checked memory first and recognized the same shared-mutable-state bug in async code, with no re-learning:

```python
async def fetch_all(self, endpoints):
    for coro in asyncio.as_completed(tasks):
        self.responses.append(await coro)  # Same pattern!
```

The lead adds `tools=[{"type": "memory_20250818", "name": "memory"}]` to the request and executes Claude's memory calls in the application.